**Glossary: terms for failure handling in connector sign-up with Claude**

The entries cover sign-up from a connector, part of signing in with Claude (beta).

**Claude's request.** The authorization request that Claude sends to your authorization server, asking for access to the person's account with you. It supplies the `redirect_uri` and `state` for any error that you send back to Claude.

**Your sign-in request.** The nested request that your server sends to `auth.claude.com` to learn who the person is. If it fails, Claude's request stays saved, and the kind of failure decides the next screen.

**`access_denied`, received.** A possible result of your sign-in request. Respond with your login page, and include a way to cancel.

**Other sign-in failure.** Any failure of your sign-in request besides `access_denied`. Respond by offering another try.

**`error=access_denied`, sent.** Your redirect to Claude when the person declines on your permission screen, or cancels from the login page shown after a received `access_denied`.

**`error=server_error`, sent.** Your redirect to Claude when a sign-in request failed for another reason and the retry failed too.

**Unmatched `state`.** A `state` on your callback that corresponds to no saved Claude request and to no flow that your own product began. Both lookups must come up empty: a value from a sign-in started in your product is a match.

**Bad `iss`.** A callback whose `iss` is absent or wrong. It is handled the same way as an unmatched `state`: the browser goes to an error page on your own site, never to Claude's `redirect_uri`.

**Expired request.** A Claude request saved more than 30 minutes before the redirect. It receives no redirect at all, with or without an error code.